**Q: How long does something stay in Claude's prompt cache? If it expires after a few minutes, won't a long session lose it halfway through?**

By default, content cached by prompt caching in the Claude API lives for 5 minutes. That isn't a hard limit counted from the first request, though. Each time a request reuses the cached content, the 5-minute timer refreshes, and the refresh costs nothing extra. A session in which you ask about the same document every two or three minutes therefore keeps the cache alive well past five minutes in total. What matters is the gap between uses. For longer gaps, you can optionally extend the lifetime to 1 hour, which carries a higher cache-write price.